`state_changes`, the side-effect list in a `browser_state` block of the Claude API's browser use tool (`browser_toolset_20260801`), is not an inventory of downloads in progress. Report each event once. A single block holds at most one entry per `download_id`, so a download that starts and finishes during the same call reports only `download_completed`. Never send `state_changes` on an `is_error: true` result; an event that occurred during a failed call goes on the next successful result.